**Auto mode in the VS Code mode picker**

Auto mode in Claude Code for VS Code stopped depending on the bypass-permissions setting in version 2.1.154, released May 28, 2026. Until then, that setting was required for auto mode to appear in the mode picker. The release also added a dismissable notice on the new-session screen that explained auto mode the first time it was active.